**I've only ever made regular Messages API calls to Claude Sonnet 5.5. What would I gain by switching my report generator to batches?**

You get a lower price and access to longer outputs. On the Message Batches API, Claude Sonnet 5.5 is billed at a 50% discount on both input and output, so the base rates of $2 and $10 per million tokens work out to $1 and $5.

The longer output is a beta feature and isn't automatic. Synchronous Messages API calls to Claude Sonnet 5.5 max out at 128K output tokens. On the Message Batches API that limit can rise to 300K tokens, provided you send the `output-300k-2026-03-24` beta header.